**Years of RAG work taught me to write "always cite your sources as [1], [2]" in every prompt. Is that still needed with Claude's `search_result` blocks?**

You can drop it. When the `search_result` blocks that hold your documents have `"citations": {"enabled": true}`, a supported model such as `claude-opus-5-6` cites them automatically in the Messages API, with no special prompting. Ask the question, and the citations show up on the response's text blocks that draw on your content. This holds whether the blocks came back from a tool call or sat in the user message.

One kind of prompt does work against it: if you ask for only JSON, the response might contain few citations or none at all.